To learn whether the USPTO accepted a §8 trademark declaration, a user of Anthropic's ip-legal plugin has to check TSDR or the IP management system. A "filed" label in the plugin's portfolio register only reflects what a person reported. Deadlines there are calculated from supplied dates, with no verification against the USPTO TSDR, WIPO or another registry and no reading of office records. "The register is a working copy; the registry is the source of truth," states the skill that keeps it, `/ip-legal:portfolio` in the claude-for-legal repository.